PNG and JPEG are the formats that a Model Context Protocol (MCP) server can expect any icon-rendering client to handle, because such clients MUST support `image/png` and `image/jpeg` (along with `image/jpg`). Two more formats are at the SHOULD level: `image/svg+xml`, which scales but calls for security precautions, and `image/webp`. In schema version 2026-07-28, a server attaches these sized images to a `ResourceTemplate` for display in a user interface through the optional `icons` field.